# Giving one user group its own plugin availability on Claude Enterprise

Availability is the setting that controls whether members of a Claude organization can see, install, or automatically receive a plugin in claude.ai and Cowork. On Enterprise plans, a user group can have an availability that differs from the rest of the organization. One team might get a plugin installed by default while nobody else sees it. Team plans don't have a group setting.

## Checklist

**Groups exist.** The groups you can choose are the ones listed at **Organization settings > Groups**. They arrive in one of two ways: they sync from your identity provider through SCIM, or you create one on that page with **Add group**. In an organization without groups, the picker shows **No groups in this organization.**

**Your role allows it.** Owners and Primary Owners can set group availability. Anyone else needs a custom role with both of these permissions:

| Permission | Level |
| :- | :- |
| **Libraries** | **Can manage** |
| **Identity & Access** | **Can view** |

## Steps

1. In **Organization settings**, open the **Inventory** tab of **Plugins & skills**. If your layout has a **Plugins** page under a **Library** group, open that page, which lists the same items.
2. Find the plugin's row and open the menu at the end of it. The **Default access** entry there is the availability for the whole organization.
3. Select **Group access…**.
4. Choose a group, then choose the availability for that group.